**How Claude prepares a page rewrite with the seo-ai-visibility skill**

The seo-ai-visibility skill in Anthropic's small-business plugin has Claude do some groundwork before it rewrites a business owner's web pages. Its content rewrite guide points to these steps.

**Step 1: Read the shared voice profile.** Claude does this before writing anything in the owner's name. The reason given is that a page sounding like a marketing agency's work is precisely what the owner wants to avoid.

**Step 2: Find the facts that need confirming.** The guide's honesty rule reads: "Never write a fact the owner has not confirmed." Rewriting is not inventing. The guide warns that specific detail is what makes a page work, and this creates constant pressure to fill gaps with plausible numbers.

**Step 3: Ask once, in a batch.** The guide's sample request looks like this:

```
To write these pages properly I need six things confirmed:

1. Standard tune-up price — the site says USD 89, is that current?
2. Emergency response time you'll actually stand behind
3. Which towns you'll drive to, and which you won't
4. License number as it should appear
5. Year founded — the About page says 2009, the footer says 2011
6. Saturday hours — the site and your Google listing disagree
```

**Step 4: Write in four parts.** Claude answers the page's question within the first two sentences. It then gives specifics (prices, timelines, inclusions, exclusions, service area), adds context (why it matters, how the work is done, what to expect), and finishes with a single next step: call, book or ask.

**Step 5: Mark what is still missing.** Where the owner has not answered, Claude leaves a visible gap instead of a guess. The guide treats "PRICE TO CONFIRM" as fine to hand an owner, and a made-up price on a live page as not acceptable.